**Q: I want my Claude Code hook to show the person at the keyboard a warning. Which field does that, and what happens when I run through the Agent SDK instead?**

Use `systemMessage` in the hook's JSON output. It holds a warning message shown to the user and has no default value:

```json
{ "systemMessage": "Tests have not been run since the last edit" }
```

In Agent SDK output and in `--output-format stream-json` output, the message can arrive as an `SDKInformationalMessage`, so look for it there. Every event accepts the field, but some deliver it somewhere other than the transcript, and some, such as `Notification` and `StopFailure`, discard it. The string is capped at 10,000 characters.